Choosing which Claude model to use, and at what effort, is the job claimed by one plugin in the Claude marketplace. According to its listing, the plugin makes that choice for every task and also for every helper agent. The listing sums up the aim and method as "best quality at the lowest cost, learning from your outcomes." The plugin that carries this description is called ModelMancer.